**Self-hosted Agent Proxy: where the Anthropic tokens are kept**

The self-hosted Agent Proxy for Claude Code holds the Anthropic tokens of the runners that register through it and of their sessions. Anthropic tokens are the runner and session tokens that the Anthropic API accepts directly. The proxy stores them in memory and attaches them to requests for some API routes, and model calls are among those routes.